`vouch-status` prints a compact status dashboard for a project built with Vouch, a plugin in the Claude plugin marketplace. The dashboard shows current run progress, a phase breakdown, the last N runs, the budget balance and the latest adversary survival rate. According to the listing, it is useful at any point during or after a run.